**Memo: moving an MCP-connected agent from the Claude API to Amazon Bedrock**

Our agent in Claude Managed Agents calls tools on a Model Context Protocol (MCP) server through the MCP connector, which is in beta on both platforms. This memo separates what changes on Amazon Bedrock from what holds for the feature generally.

**What changes on Bedrock**

- *Server addressing.* Today each `mcp_servers` entry names its server by URL. On Bedrock, AgentCore Gateways replace those URLs, so the declarations cannot be copied over unchanged.
- *Approvals.* On the Claude API, our `mcp_toolset` (the `tools` entry that configures the server's tools) relies on the default permission policy `always_ask`, under which a user approves every MCP tool call first. Bedrock's default is different. We need to read the Managed Agents guidance for Amazon Bedrock before assuming anything about approvals. The policy is configurable through `permission_policy`.

**What holds for the feature**

- *Models.* The connector supports claude-fable-5-2, claude-mythos-5-2, claude-fable-5-1, claude-mythos-5-1, claude-fable-5, claude-mythos-5, claude-mythos-preview, claude-opus-5-6, claude-opus-5-5, claude-opus-5, claude-sonnet-5-6, claude-sonnet-5-5, claude-sonnet-5, claude-haiku-5-5, claude-haiku-4-5-20251001, claude-opus-4-8, claude-opus-4-7, claude-opus-4-6, claude-sonnet-4-6 and claude-opus-4-5-20251101. Our agent runs on claude-sonnet-5-5, which is on that list.
- *Retention.* Sessions are stateful resources whose transcripts stay until they are deleted. Managed Agents and its MCP connector are not eligible for zero data retention (ZDR), apart from self-hosted Managed Agents under Legacy ZDR.

**Next steps**

Work out the gateway that stands in for our server URL, find out which permission policy applies by default on Bedrock, and decide whether our tools need a different one.